For one unusual request, a workout-planning backend encodes its payload by hand and sends it through the Anthropic client's generic HTTP methods. That line has sat unnoticed for months. The developer is now listing what to check for the upgrade from the 0.x `anthropic` Python SDK to 1.x.

This call belongs on the list. Calls to `client.get`, `client.post`, `client.put`, `client.patch` or `client.delete` need review when they pass raw bytes as `body=`. The bytes can appear in three forms:

```python
body=b"..."
body=text.encode()
body=payload   # a variable that holds bytes
```

A search with `rg -n -F 'body='` finds the candidates. The third form does not look like bytes on the page, so the variable has to be traced back to its assignment. Hits on some other library's client are an unrelated use of the name and are left alone.